Yuki maintains a trip planner for a student exchange program. The argument list for the flight search that Claude calls has grown flat and repetitive: `origin_code`, `origin_name`, `alternate_code`, `alternate_name`. Each new airport detail would mean adding two more fields.

The Anthropic Ruby SDK supports nested models. An `Anthropic::BaseModel`, the class that defines structured input for tools and structured outputs, can use another `Anthropic::BaseModel` subclass as a field type. Yuki defines the airport once and refers to it wherever an airport is needed. The nested class works with `required` and with `optional`, and `nil?: true` lets the field accept `nil`.

```ruby
class Airport < Anthropic::BaseModel
  required :code, String
  required :name, String
end

class FlightSearch < Anthropic::BaseModel
  required :origin, Airport           # Nested object
  optional :alternate, Airport, nil?: true
end
```